The Zebra BI plugin for Claude makes data stories, which are narratives built from a dataset and illustrated with Zebra BI charts, and its marketplace listing gives several ways to export them. A story can leave the conversation as a PDF, as a shareable artifact page, or as PowerPoint and Excel files. The PowerPoint and Excel files contain live Zebra BI visuals.